A mistyped API key isn't caught by a trial call when you store it for Claude, since nothing is sent to the service to check it. The way to confirm the secret is to have Claude use the service: wait roughly a minute after adding it, then make the request in a Slack channel that has the Bundle attached. This lack of validation applies to creating a Claude Tag Bundle credential through the Claude Tag API, which is in beta and available to Claude Enterprise organizations only.